Form fields such as the account ID travel on to the next address if your server answers a `POST` with a 307 redirect. Reply with 303 or 302 instead when a logged-in user submits the form that connects their Claude identity. Check your security headers as well: where the Content Security Policy restricts forms through `form-action`, that directive has to list `https://auth.claude.com`. Both adjustments belong to adding Sign in with Claude (beta) to an existing logged-in account.